**Tag values visible in the response but not in your output**

The raw response contains tag values, yet the spreadsheet that your code produces has an empty tag column. In that situation, compare the key that the code reads with the key shown in the rows. The Usage and Cost Analytics API (reports by project tag, beta) returns the tag key as it's stored, so that spelling is the one to use. If the spelling matches and the request does group by the tag, review the expected causes of rows lacking a project or tag value.